**Prompts and retries for sandboxed commands in Claude Code**

When a command is blocked in Claude Code's Bash sandbox (the filesystem and network isolation on macOS, Linux and WSL2), whether Claude may try it again outside the sandbox is decided by `sandbox.allowUnsandboxedCommands`, which can permit or prohibit it. Skipping the permission prompt for commands that run sandboxed is handled by `sandbox.autoAllowBashIfSandboxed`. These keys are accepted in `~/.claude/settings.json`, `.claude/settings.json`, `.claude/settings.local.json` and managed settings.